A procurement analyst at a logistics firm is asked why the company's AI supplier keeps mentioning Amazon hardware, and whether that has changed anything the firm can buy. The answer goes back to an announcement by Anthropic on December 3, 2024. Anthropic said that, as part of its expanded collaboration with AWS, it had begun optimizing Claude models to run on AWS Trainium2, which it described as the most advanced AI chip from AWS.

Two changes for customers came with that news. As a preview of what Trainium2 makes possible, Claude 3.5 Haiku gained latency-optimized inference in Amazon Bedrock. Anthropic also said it was adding support for model distillation in Amazon Bedrock, a technique that brings the intelligence of larger Claude models to its faster and more cost-effective models. Both were released in preview that day.